**Q: When did MCP Tasks show up in Claude Managed Agents, and is it a finished feature?**

Anthropic announced MCP Tasks for Claude Managed Agents on December 9, 2026, and the announcement described it as a beta release. An MCP Task is a background job: an MCP server that the agent calls can run a long call this way for up to 24 hours, and the agent keeps working in the meantime. The beta, as announced on that date, covered the Claude API, Claude Platform on AWS, and Claude Models on Google Cloud (Anthropic managed), for eligible models.